# Checklist: diagnosing the Claude Code VS Code extension from outside the chat panel

Some problems with the Claude Code extension for VS Code are solved with tools other than the chat panel. One tool is the standalone Claude Code CLI, which you install and then start by typing `claude` in a terminal. The other is the log.

**Claude gives no answer to a prompt**

- [ ] Install the standalone CLI.
- [ ] Run `claude` in your terminal and check whether it gives a more detailed error.
- [ ] Report the problem.

**The panel asks for a sign-in although your shell has `ANTHROPIC_API_KEY`**

Signing in with your Claude account settles the request. If you prefer the key:

- [ ] Install the standalone CLI.
- [ ] Run `claude` in the shell that has the variable, and approve the key.
- [ ] Quit VS Code.
- [ ] Run `code .` from that shell, which lets VS Code inherit the variable.

**The chat panel doesn't load**

This list applies once you have updated the extension to v2.1.309 or later, run **Developer: Reload Window**, and tried the steps in any `Claude Code couldn’t load` notice.

- [ ] Open the Command Palette and choose **Claude Code: Show Logs**.
- [ ] Copy the log and strip out anything private.
- [ ] Report the issue on the public tracker, https://github.com/anthropics/claude-code/issues.